Dropping effort from `high` to `low` cut one model's cost per solved task from $1.39 USD to $0.39 USD, while its solve rate moved from 96.3% to 94.6%. The test covered the 463 problems, out of 478 in Anthropic's SWE-bench Pro subset, whose reference solutions also pass without network access. Even the cheaper run beat Claude Fable 5.1 at its default (92.4%, $1.17 USD) for about a third of the cost. The model was Claude Fable 5.2, for which `high` is the Messages API default.